Sorting Claude's tools by location of execution yields two piles. Into the first go the functions a developer defines, together with `bash` and `text_editor`: their code runs in the developer's own application, and Claude Platform calls them client tools. Into the second go tools like `tool_search`, `code_execution`, `web_fetch` and `web_search`, whose work happens on Anthropic's infrastructure; these are server tools. Place of execution is the main line that separates the two.